**Restricting Code to remote environments in Claude Desktop on 3P**

To leave only remote environments, such as SSH, in the Code surface of Claude Desktop on 3P (third-party), an administrator can switch off Code sessions that execute on the user's own machine. WSL sessions are switched off as well. The restriction does not reach chats or tasks, which keep running on the device, and it has no effect on Claude Code launched from a terminal. From version 2.42304.0, the boolean key for this is `disableDesktopLocalSessions`, labeled "Disable local Code sessions".